For a pull request from a Claude Code session, plan for both a branch push and calls to GitHub's REST API. Where a runner lacks Anthropic-managed git (the git access from claude.ai), the push uses a **Basic** credential for `github.com`, username `x-access-token`, password the token. The API calls, which Claude can send with `curl`, use a **Bearer** credential for `api.github.com`. Both hold a GitHub token without admin rights and go in a bundle covering those sessions behind the self-hosted Agent Proxy (public beta). Any method restriction must still permit `GET` and `POST`.